"I can't tell whether Zoom is even notifying my program," a QA engineer says while testing a Windows meeting client whose event handlers are all silent. For debugging, the Windows Meeting SDK guide in the partner-built Zoom plugin (anthropics/knowledge-work-plugins) recommends adding basic `std::cout` logging to callbacks, so that the console shows when each one fires. It gives two examples:

```cpp
void AuthServiceEventListener::onZoomIdentityExpired() {
    std::cout << "[AUTH] Zoom identity expired! Need to regenerate JWT token." << std::endl;
}

void MeetingServiceEventListener::onMeetingStatisticsWarningNotification(StatisticsWarningType type) {
    std::cout << "[MEETING] Statistics warning: " << static_cast<int>(type) << std::endl;
}
```

The first message reports that the Zoom identity has expired and that the JWT token must be regenerated. The second covers statistics warnings, such as network issues, and prints the warning type as a number through `static_cast<int>(type)`. With lines like these in place, the engineer can match console output to what happens during a test call.